**Getting back into an earlier Claude Code session**

Returning to past work in Claude Code depends on where the session lives. To continue a cloud session from your own terminal, run `claude --teleport`. To pick up a particular session that you can identify by name, by ID, or by the absolute path of its `.jsonl` transcript file, pass that value to `--resume` or its short form `-r`. A session named `auth-refactor`, for instance, comes back with `claude --resume auth-refactor`. When you would rather browse than type an identifier, the same `--resume` flag offers an interactive picker for selecting the session.